**Q: We run on the GKE add-on, so no projected tokens in sandbox pods. If someone copied a pod's nonce, could they replay it from another address?**

A: The nonce alone isn't accepted. On the direct path (`-claim-mode direct`), which the GKE add-on needs, `cma-dispatcher` (anthropics/anthropic-cli) reads the per-sandbox nonce from the `X-CMA-Assignment-Nonce` header of `GET /work-item`. It accepts the request only when all of these hold: the nonce matches a live sandbox under a constant-time compare, the request's TCP peer address is the address of that sandbox's pod, and the pod is observed Running. A deleted pod is refused, as is a changed address, and every ambiguity fails closed, meaning the request is denied.